"Add SSH connection" is the option that starts an SSH session in the Code tab of Claude Desktop, a session in which Claude Code runs on a remote machine that the user manages. It is found by opening the environment selector under the prompt box, and it may be listed under "Other machines". After selecting it, the user picks a folder on the remote machine.